**Q: I manage a team that will soon work alongside an AI agent. A few of them worry that overruling it will look like they broke something. What should their training cover?**

The agent playbook from Anthropic's forward deployed engineering (FDE) team lists four things that people working with an agent need to know: what it does, what it does not do, how to escalate, and how to override it. It also speaks to your team's worry directly. Users need to know that overriding the agent is expected rather than a sign that something has gone wrong. The FDE team places this training in step 12, Plan the rollout.